Many web tasks call for a browser of some kind but not for the user's personal one. That was Anthropic's reasoning when, on August 26, 2026, it announced that Claude would have a browser of its own built into Claude Cowork. Before that date, web access in Cowork depended on opening the user's own browser to Claude, which was done through the Claude in Chrome extension.